After fixing one painfully slow step, the developer of an e-commerce back-office agent on Claude Haiku 5.5 is tempted to defer every result. The agent has a price lookup that takes two seconds and a catalog reindex on another system that takes ten minutes.

Only the reindex suits async tools on the Messages API. The feature is meant for custom tools that take minutes, for example a test run, a build, or a job on another system. For those, the app replies with a `tool_result` marked `status: "running"` and sends the outcome later. The price lookup should return an ordinary result. Delivering a result later usually costs an additional request and a response, so for a tool that finishes in seconds, the plain single result is simpler.